**New to Claude Managed Agents. Can server-side evaluation be switched on for a single tool, or is it all-or-nothing?**

Either scope works. The policy that lets the server evaluate each tool call is `auto`, written as `{"type": "auto"}`, and it is valid anywhere a `permission_policy` is accepted. Put it in a toolset's `default_config` to cover all of that toolset's tools, or in one `configs` entry to cover a single tool. Both placements work on the agent toolset and on an `mcp_toolset`, and a custom tool accepts the policy as well. This entry applies it to `write` alone:

```json
{
  "type": "agent_toolset_20260401",
  "configs": [
    { "name": "write", "permission_policy": { "type": "auto" } },
    { "name": "web_fetch", "enabled": false },
    { "name": "web_search", "enabled": false }
  ]
}
```

Neither toolset kind defaults to `auto`, so set it explicitly.